**I assumed the Activity page in Claude Tag admin settings shows everything that happens. One of our channel managers rotated a credential yesterday and there's nothing there. Was it not logged?**

It was logged, but somewhere else. The **Activity** page at `claude.ai/admin-settings/claude-tag/audit` covers scheduled work, memory, and network events, and it doesn't list channel manager events.

Actions involving channel managers, the people assigned to configure Claude for specific Slack channels, go to your organization's audit log, which you read through the Compliance API. That log holds three kinds of record: role channel assignments, credential changes such as the rotation you're looking for, and changes saved from a channel's Configure page.